**How to set up and use the Orshot plugin**

Orshot is a plugin in the Claude marketplace, listed at https://claude.com/marketplace/plugins/orshot. According to its listing, it makes visual content from Orshot templates and then posts and schedules that content. The plugin contains skills, the parts that do the designing, rendering and posting, and it works together with a second piece called the Orshot connector.

1. **Add the connector.** The Orshot connector's address is `https://mcp.orshot.com/mcp`.
2. **Sign in.** The listing names signing in as the step that goes with adding the connector. The two steps together are what let the skills design, render and post.
3. **Choose what to make.** Five kinds of output are named: videos, social posts, carousels, ads and PDFs. Each is made from an Orshot template.
4. **Post or schedule the result.** After the content is made, the plugin handles both posting and scheduling.

As an example, someone who wants a carousel would first add `https://mcp.orshot.com/mcp` and sign in. The plugin's skills could then design the carousel from an Orshot template, render it and post it. The same preparation applies when the goal is a video, an ad, a social post or a PDF.